Gradients, textures and layered effects give an interface visual depth, while asymmetry and grid-breaking elements shape its spatial composition. Movement is handled through orchestrated motion and interactions triggered by scrolling, and typography is treated thoughtfully, with unexpected font pairings. These four areas are among the key design areas named in the Claude marketplace listing for the Frontend Design plugin.